# Questions and Answers: PKCE in the Zoom Plugin's OAuth Skill

**Where is this material found?**
Anthropic's GitHub repository `anthropics/knowledge-work-plugins` hosts a partner-built Zoom plugin for Claude. Its OAuth skill includes the concept guide `skills/oauth/concepts/pkce.md`.

**What is PKCE, and how is it said?**
The letters stand for Proof Key for Code Exchange, and the name is pronounced "pixy". It extends OAuth 2.0 security to public clients, which are unable to store a client secret securely.

**Must a desktop app or SPA use it?**
Yes. The guide treats desktop apps, single-page apps (SPAs) and mobile apps as public, client-side clients. They cannot hold secrets, so PKCE is required for them.

**What about a backend server?**
Backend servers and traditional web apps are confidential, server-side clients. They are able to store secrets, and the guide makes PKCE optional for them.

**How does the guide create the PKCE parameters?**
A JavaScript function called `generatePKCE()` builds a random secret (the verifier) and its SHA256 hash (the challenge). It loads the module with `require('crypto')`, and its key expressions are these:

```javascript
const crypto = require('crypto');

const verifier = crypto.randomBytes(32).toString('base64url');
const challenge = crypto.createHash('sha256').update(verifier).digest('base64url');
```

**What encoding is used, and what does the function return?**
Both values are base64url-encoded, and the guide's comment on the verifier notes that the encoding has no padding. The function returns an object in which `code_verifier` holds the verifier and `code_challenge` holds the challenge.